Marking up a PDF together with Claude while watching the result is the job of a skill in anthropics/knowledge-work-plugins, a GitHub repository from Anthropic. A local PDF server displays the document live, so highlights, annotations, stamps, form entries, signatures and initials come with real-time visual feedback and both sides can review the markup. The skill that provides this is named view-pdf and ships in the pdf-viewer plugin.